**Question:** Claude Motion to Mirage plugin: it ships a whole set of tools for trimming and exporting, right?

**Answer:** No, it provides only one tool. The marketplace listing for the Claude Motion to Mirage plugin names a single entry under Tools:

```
import-claude-motion-from-url
```

That tool matches the plugin's stated purpose, which is importing a Claude Motion video into Mirage so that the video can be edited further. No trimming tool or exporting tool appears in the plugin's list of tools. The plugin covers the import step, and the further editing of the video takes place in Mirage once the Claude Motion video has been brought in.